Messages from a user and results from tools go in, and a stream of events comes back: in Claude Managed Agents (beta), the object that carries this exchange for a single run is the Session. What the run is configured with is stored separately. The model, the system prompt, the tools, the MCP servers and the skills are saved together in a persisted object that each Session references, and that object is the Agent.